JSON-RPC messages that pass over postMessage, with neither stdio nor HTTP as the transport, connect an interactive HTML app in a chat to the host application that renders it. A developer who knows the core Model Context Protocol (MCP) will recognize `tools/call`, which regular MCP also uses. A message like `ui/initialize` belongs to apps specifically. This mix of shared and app-specific messages is the dialect of MCP that MCP Apps use.